Unified Claude, which merges chat and Claude Cowork, gives every conversation the same starting place. A conversation moves into agentic work, where Claude runs code or works with files and returns finished work, when the task calls for it. For a Claude Enterprise organization this changes what is being budgeted. The budget covers one mix of chat and agentic work, and the tasks that members bring to Claude determine the shape of that mix.